What should a per-case log file look like so that no conversion script is needed? A developer testing a flight-delay claims bot asks this before writing the eval harness.

The built-in adapter of the hillclimb eval report, the component that turns a run directory into the hillclimb state schema (v2), reads `traces/<id>.json` directly as a `Turn[]` list. A `Turn` is one transcript entry with a `role` and a `content` string. The file is therefore a flat array. A tool call is not nested inside an assistant message. It is a separate `{role: "tool_call", name, content}` entry, and the tool's reply is a separate `{role: "tool_result", content}` entry. A file at `traces/claim-07.json` could hold:

```json
[
  {"role": "user", "content": "Was my flight late?"},
  {"role": "tool_call", "name": "flight_status", "content": "{\n  \"flight\": \"XY12\"\n}"},
  {"role": "tool_result", "content": "{\n  \"delay_min\": 190\n}"},
  {"role": "assistant", "content": "Yes, by 190 minutes."}
]
```